`01_code_execution.py` is the first program of the Building blocks code-along in `anthropics/cwc-workshops`, and it pairs code execution with the Files API.

```bash
python 01_code_execution.py
```

It uploads a week of stop events as a CSV, mounts the file in Anthropic's sandbox and asks a question in English. Claude writes the analysis code and Anthropic runs it. The user sees the code (marked `>>>`), its output, a short answer and, on the last line, the `container` id. At no point does the file pass through the prompt.